Volunteers in a programmers' chat community are assembling reference answers for their question-answering bot. One entry is still empty: when an application must be ready for HIPAA, can its developer prompt Claude directly from their own code?

The answer to record is yes. The Messages API, which gives direct model prompting access on Claude Platform, is eligible for HIPAA readiness, and `/v1/messages` is the endpoint that the status applies to. Its HIPAA status is the single word "Eligible". In the Python SDK, a basic request looks like this:

```python
import anthropic

message = anthropic.Anthropic().messages.create(
    model="claude-opus-5-6",
    max_tokens=1024,
    messages=[{"role": "user", "content": "Hello, Claude"}],
)
```

The bot should keep the word "eligible" and avoid promising more than that. It should also treat zero data retention as a different item: the Messages API is eligible there too, but restrictions apply to the models Anthropic calls Covered Models.